Claude Fable 5.1 and Claude Mythos 5.1 cost $10 / $50 per million tokens, as listed in Anthropic's changelog. This is the same pricing as Claude Fable 5, the model that Fable 5.1 succeeds. The one price change announced for the two models concerns cache reads, which dropped to $0.25 per million tokens.